**Q: Resend connector for Claude: what can it do with outgoing email?**

The Resend connector in the Claude marketplace covers six operations on outgoing email: send, list, get, cancel, update and batch send. Messages can be written in HTML or plain text. Attachments can come from three places: a local file, a URL or base64 data. For addressing, the connector supports CC/BCC and reply-to. It also supports scheduling, tags and topic-based sending, where topics are the subscription topics that the same connector manages. Cancelling is handled by the tool named `cancel-email`.